A dashboard that charts Claude Code usage over time will lose its past if it is simply repointed at a new Claude Enterprise organization, where reporting starts from scratch. Export the history from Claude Console ahead of the cutover. The integration also needs a fresh credential, since the Enterprise Analytics/Admin API requires a key created inside the Enterprise organization and an old Console key won't carry over. Expect a split view if CI or other traffic stays on Console API keys, because that usage is visible in Console reporting and nowhere else.